**The browser part of my MCP sign-in worked, and only afterward did Claude Code complain about TLS. Shouldn't it have failed at the start?**

The refusal comes when the token request is due, which is after the browser sign-in, so that step succeeds first. It happens again whenever Claude Code refreshes the server's token. On the v2 MCP runtime the message reads:

```text
Refusing to send credentials to non-https token endpoint 'http://192.168.1.50:8123/oauth/token'. OAuth token requests MUST use TLS (localhost / *.localhost / 127.0.0.1 / ::1 are exempt).
```

At sign-in, `claude mcp login <name>` prints it after `Couldn't complete authentication for "<name>":`, while `/mcp` displays it under the server's menu.